**How far can I trust a Purview label rule in Inference hooks against someone determined to upload a restricted file?**

It won't stop that person. A Microsoft Purview sensitivity label is just text stored in the file, and anyone able to edit the file can alter or strip it. A label rule on your AI security server, using the beta file checks in Claude Enterprise Inference hooks, is good for catching mistakes such as an accidental upload. A member who intends to evade it can do so.

Two practices follow. First, the absence of a found label shouldn't be your only reason for allowing a file. Second, run the rule against files that your own organization labeled before you depend on it.